Diego hosts a packaged Claude Code plugin behind his company's gateway. To steer the download to a particular backend, he added a header to the plugin's row in the catalog. The gateway logs show that requests arrive without it.

Claude Code removed it. In `marketplace.json`, a plugin entry with an `archive` source can carry `headers`, but catalog entries may not set request-routing or identity headers there. Claude Code drops such a header at download time.

`claude plugin validate <path>` shows this ahead of time on `plugins[i].headers.<name>`:

```text
Header "x" is a request-routing/identity header that catalog entries may not set; Claude Code drops it at download time.
```

The message is a Warning and not an Error, so it is easy to skim past. Diego removes the header from the entry and sets up the host so that the download works without it.